**Checklist: using the Zoom plugin's method guide with a different Windows Meeting SDK version**

The Virtual Method Implementation Guide in the partner-built Zoom plugin (anthropics/knowledge-work-plugins) describes one release, Zoom Windows Meeting SDK v6.7.2.26830. It warns that other versions may have different required methods. Required methods are the pure virtual ones, marked `= 0` in the SDK headers, and missing a single one produces an abstract class error at compile time.

- [ ] **Note your version.** If it isn't v6.7.2.26830, the guide's method lists may not match your headers.
- [ ] **List the authentication methods.** Run `grep "= 0" SDK/x64/h/auth_service_interface.h`.
- [ ] **List the meeting methods.** Run `grep "= 0" SDK/x64/h/meeting_service_interface.h`.
- [ ] **Compare both outputs with the guide.** The purpose is to identify methods that are new or that were removed.
- [ ] **Check the counts against the baseline.** Adding `-c` makes `grep` print a number. On v6.7.2.26830 the authentication header should give 6 and the meeting header should give 9:

```bash
grep -c "= 0" SDK/x64/h/auth_service_interface.h
grep -c "= 0" SDK/x64/h/meeting_service_interface.h
```

- [ ] **Remember the Custom UI baseline.** An app that uses Custom UI mode (`ENABLE_CUSTOMIZED_UI_FLAG`) needs four further event interfaces. For v6.7.2.26830 the guide counts six methods in `ICustomizedVideoContainerEvent`, three each in `ICustomizedUIMgrEvent` and `ICustomizedShareRenderEvent`, and one in `ICustomizedImmersiveContainerEvent`, which makes 13 in total.